Identical fast mode requests to Claude Opus 4.6 can end differently depending on the platform. On Claude Models on Google Cloud (Anthropic managed), asking for `speed: "fast"` fails with `400`, even when the beta header is sent. Outside that platform exception, the request goes through without any speed gain, and the response's `usage.speed` reads `"standard"`. The reason is that Claude Opus 4.6 lacks fast mode support, and the header that lets the request succeed anyway is `fast-mode-2026-02-01`.